# Comparing `hillclimb`, `cost-optimize` and `latency-optimize`

Three `/claude-api` workflows can use the same eval of a Claude-powered app. They differ in where they begin looking for changes.

| Workflow | Starting point | Role of the eval |
|---|---|---|
| `/claude-api hillclimb` | The eval's failures | Run every round to measure each change |
| `/claude-api cost-optimize` | Where the money goes | Confirms that quality holds |
| `/claude-api latency-optimize` | Where the time goes | Confirms that quality holds |

A hill-climb's final report points to one of the other two under a particular condition: the climb's goal was neither cost nor latency, and the user still cares about one of them. Remaining concern about spend leads to `/claude-api cost-optimize`. Remaining concern about response time leads to `/claude-api latency-optimize`. In both cases the existing eval is reused as the quality check.

Naming the next workflow is separate from listing unfinished ideas within the hill-climb. The report offers those without being asked, and each one is concrete enough to act on. Examples of the expected level of detail:

- `effort=medium` seemed promising for latency, but the prompt was never re-tuned for that setting.
- The description of the `summarize` tool remains vague.
- The judge (the model that grades eval outputs) could move to `claude-sonnet-5-6`.

Ideas that appeared to need a larger change than the agreed target permitted belong on the same list.

The list matters when the climb produced no measurable gain, too. A report that admits the score did not move and describes what more budget could be spent on serves the user better than one that dresses up a marginal improvement.